Something puzzles the developer of a real-estate listing agent on Claude Opus 5.6. After the buyer's question, the app adds a one-turn note: "Quote prices per square meter." Claude calls the property-search tool, the app returns the results, and the final answer disregards the note, although the buyer typed nothing new.

The note is a turn-scoped system message, set with `clear_at: "next_user_message"` in the Claude Messages API. Its text renders, meaning the model receives it, only while no `role: "user"` message comes after it in `messages`. A user message that carries only `tool_result` blocks counts, so returning the search results cleared the note.

To keep it in view through a client-side tool loop, the app appends it again after each `tool_result` message. This beta feature needs the `mid-conversation-system-clear-at-2026-08-21` header and works on the models and platforms that support mid-conversation system messages.